**Two requests from an analytics team**

A fitness-studio chain has two items on its backlog. Analysts want to hand Claude an attendance file and keep working in the same environment over several questions. Engineers want a script to call their membership-lookup tool repeatedly as part of a calculation.

These map to two different Claude Platform features. The analysts' request belongs to the Code Execution tool, which covers uploading files and reusing a container, the environment in which the code runs. The engineers' request belongs to Programmatic Tool Calling, abbreviated PTC, which lets tools be invoked from code under a script execution model.

The way to sort future tickets is by what they need. File upload and container reuse point to the Code Execution tool, and calling a tool from inside a script points to PTC. PTC has its own setup and guidance on when it pays, which the engineers should weigh first.